Before a Google Cloud project sends any user profile ID to attribute requests to end customers, link it to the organization where those profiles get created, and then report the linked projects to your Anthropic account team. That organization is on the Claude API unless you chose Claude Platform on AWS for it. This per-project linking is the setup for Claude Models on Google Cloud (Google managed), and it applies to each project that sends IDs.